**Reference: The Four Sections of `promptfooconfig.yaml` Compared**

The evaluation for the Text-to-SQL with Claude cookbook in Anthropic's claude-cookbooks repository uses Promptfoo, an evaluation tool, and centers on the configuration file `promptfooconfig.yaml`. Each of the file's four sections answers a different question.

| Section | Question it answers | What it does |
|---|---|---|
| Prompts | What is sent to the model? | It imports prompts from the `prompts.py` file. |
| Providers | Which model is used? | It configures the Claude model or models. |
| Tests | What is checked? | It defines test cases with inputs and expected outputs. |
| Output | How and where are results saved? | It specifies the format and location of evaluation results. |

The evaluation README notes room for choice in the last two sections. For Tests, a user can pick from Promptfoo's various built-in test types or define custom ones. For Output, Promptfoo supports various formats.

The configuration is put to work from inside the `evaluation` directory. The `ANTHROPIC_API_KEY` environment variable, or any other key that the selected providers require, has to be set first, for example with `export ANTHROPIC_API_KEY=YOUR_API_KEY`. The run command names both the configuration file and an output file:

```
npx promptfoo@latest eval -c promptfooconfig.yaml --output ../data/results.csv
```

A separate command, `npx promptfoo@latest view`, displays the results afterwards.